**What counts as "academic context" in the AI Fluency for Students self-reflection? Just my major?**

Your major is one piece of it. Academic context is one of three areas in the self-reflection exercise of Claude Academy's AI Fluency for Students course, which takes about 5 minutes and comes before you engage with AI. The area asks four things. The first is what you study and at what level, including major, year and specific courses. The second is your strongest and weakest subject areas. The third is the types of assignments that you typically work on, and the last is your academic goals for this term and beyond.